**Second session sees an empty memory**

*Claude saved notes through the memory tool on Monday. On Tuesday I started a fresh conversation and it found nothing. What do I have to carry over?*

Two things have to match for a later conversation to continue from the same memory on the Claude API. First, the new request must send the same `tools` entry:

```json
{"type": "memory_20250818", "name": "memory"}
```

Second, your handler must serve the same store that it wrote to on Monday. The memory tool, available on Claude 4 and later models, is client-side, and the memory lives entirely in your application. If Tuesday's handler maps `/memories` to a different directory or a different set of database keys, Claude sees that other content. Check both the request and the mapping.